**Q: My daily scheduled task in Claude Desktop on 3P usually pings me, but today I got nothing. I thought every run sends a notification?**

Not every run does. Claude Desktop on third-party (3P) sends a desktop notification when a scheduled run finishes, fails, waits for you, or can't start, unless you have turned notifications off. There is an exception for recurring tasks: when a run finds nothing new, Claude can end it without a notification.

A quiet day can therefore mean that the run had nothing new to report. To confirm, open the **Scheduled** page in the Claude or Code tab, or the task's own page, and read the status of the latest run.